**Q: What is the "AAN" controller in the Zoom Meeting SDK, and is there anything for remote support or broadcast production?**

According to the singleton hierarchy guide in the Zoom plugin (anthropics/knowledge-work-plugins), `IMeetingAANController` covers Advanced Audio Networking and is obtained with `GetMeetingAANController()`.

The same guide lists a controller for each of the other two areas. `IMeetingRemoteSupportController`, from `GetMeetingRemoteSupportController()`, covers remote support features. `IMeetingProductionStudioController`, from `GetMeetingProductionStudioController()`, covers production studio and broadcast features. All three are Windows-only. They sit at Level 2 of the SDK's tree of singletons, the level fetched from the meeting service after joining a meeting, and have no helpers beneath them.